Some teams would rather the browser not carry the values of the authorization URL when it is sent to `https://auth.claude.com/oauth/authorize`. They can have that in exchange for one more call from their server. Sign in with Claude, a Claude Platform feature still in beta, provides this option under the name pushed authorization request.